`watch` is a `gap_type` value in the gap-surfacer skill of Anthropic's regulatory-legal plugin (claude-for-legal repository), used for forward-looking items such as a proposed rule that is not yet final. Entries of this type get no automatic reminder. The skill has them revisited on two occasions instead: when the tracker is reviewed, or when an NPRM is logged for the same regulation.